**EFS coverage on the Claude Platform**

Enterprise Frontier Safeguards (EFS), which Anthropic announced in public beta on November 23, 2026, covers Messages API requests on the Claude Platform. It doesn't cover data that other features store, such as code execution containers and Files API uploads. Two features aren't supported: the Batch API and Claude Managed Agents.